# Phase 2 of "How We Claude Code" compared with phases 1 and 3

Anthropic's cwc-workshops repository on GitHub contains "How We Claude Code", an unmaintained workshop sample that moves from an open-ended idea to a written spec, then to design explorations, and finally to a runnable React app. The three phases differ in what they ship and in what they produce.

| Phase folder (README name) | What ships | Result |
|---|---|---|
| `phase-1-exploration` | A prompt only | A product spec for a no-account, link-based bill-splitting app |
| `phase-2-planning` | A prompt only | Four visual design directions as static HTML mockups |
| `phase-3-verify` | The fully built artifact | A separate Vite + React todo app with components verifiable at runtime |

Phase 2 resembles phase 1 in its packaging. Its content is the file `how-we-claude-code/phase-2-planning/PROMPT.MD`, and users who want the design explorations run that prompt themselves. Phase 3, by contrast, arrives already built.

The input is what sets phase 2 apart from the open-ended brainstorm before it. Its prompt directs the AI to begin by reading the phase 1 spec file and only then to help the user figure out the overall design of the app. One naming mismatch affects that step: the prompt points to `../phase-1-planning`, whereas the README lists the folder as `phase-1-exploration`.

Its output is also different in kind from the working app in phase 3. The prompt's second sentence says: "Explore 4 different designs, and create a set of HTML files with important screens for each." The README describes these files as static mockups that let a user compare the designs side by side.